**How to rework cma-dispatcher's permissions when moving to the direct path**

`cma-dispatcher` places Claude Managed Agents (CMA) sessions in sandbox pods using Kubernetes Agent Sandbox. The claim path (`-claim-mode sandbox_claim`) works through SandboxClaims and a warm pool. The direct path (`-claim-mode direct`), which the GKE add-on needs, creates Sandboxes from a SandboxTemplate. These steps cover what changes for the dispatcher's ServiceAccount.

1. **Identify what the direct path stops using.** The claim path reads `sandboxwarmpools` in `extensions.agents.x-k8s.io` with `get` and no other verb, manages `sandboxclaims`, and creates TokenReviews. The direct path uses no warm pool and requires none of these three kinds of access.

2. **Widen the `sandboxes` grant.** The direct path needs create, get, list, watch, patch and delete on it.

3. **Account for the new session handle.** The session handle is the object the dispatcher's loop uses to track a session. On the claim path it is the SandboxClaim. On the direct path the Sandbox plays that part and carries the same `anthropic.com/session-id` and handoff annotations. In both cases `patch` on the handle serves the `anthropic.com/last-active` annotation.

4. **Allow template reads.** Grant `get` on `sandboxtemplates`.

5. **Allow nonce creation.** Grant `create` on `secrets`, which covers the per-sandbox nonce the pod uses to authenticate. No delete verb belongs here: a nonce Secret's ownerReference to its Sandbox lets garbage collection remove it.

6. **Run the preflight checks.** The RBAC check verifies the verbs with SubjectAccessReviews, and on the direct path it omits TokenReview.